A broken settings file can stop the Claude Code VS Code extension from setting the model. The thing to repair is the file, whose contents are not valid JSON. Two messages signal this problem, and either one leads to that same repair: `Failed to set model: Settings file is not valid JSON` and `Couldn’t set the model: Settings file is not valid JSON`.